**Sending my tool's findings back so they can be cited**

*Claude called my search tool and my Python code found a match. How should I wrap the match so the answer carries its URL and title?*

With the Anthropic Python SDK and the Messages API, nest a search result block inside a tool result block and send that in a `user` message. All three types come from `anthropic.types`, and `tool_use_id` is the id of the `tool_use` block you're answering:

```python
from anthropic.types import (
    SearchResultBlockParam,
    TextBlockParam,
    ToolResultBlockParam,
)

message = {
    "role": "user",
    "content": [
        ToolResultBlockParam(
            type="tool_result",
            tool_use_id="toolu_01A09q90qw90lq917835lq9",
            content=[
                SearchResultBlockParam(
                    type="search_result",
                    source="https://docs.company.com/pricing",
                    title="Pricing Plans",
                    content=[
                        TextBlockParam(
                            type="text",
                            text="The Enterprise plan has custom pricing.",
                        )
                    ],
                    citations={"enabled": True},
                )
            ],
        )
    ],
}
```

One restriction applies: once a `tool_result` content array contains a `search_result`, all of its blocks must be `search_result`, and mixing in other types returns a validation error. Put any supporting text inside a search result's own `content` array, where it becomes citable too.